**How to write a listener for the Email Agent Demo**

These steps follow the listener-creator skill from Anthropic's Email Agent Demo, an application meant for local development only. A listener is a TypeScript file that reacts to an email event.

1. Read the user's request for four things: the event type that triggers the listener, the filter conditions (sender, subject keywords or time-based), the actions to take (notify, archive, star, mark as read, add label), and the priority (high, normal or low).

2. Give the file a kebab-case name that matches its purpose, such as `auto-archive-newsletters.ts` or `package-tracking.ts`.

3. Import the types and export a `config` typed `ListenerConfig`. The `id` is unique and descriptive, `name` is the human-readable text shown in the UI, `description` is optional, `enabled: true` makes the listener start enabled, and `event` holds the event type.

```typescript
import type { ListenerConfig, Email, ListenerContext } from "../types";

export const config: ListenerConfig = {
  id: "unique_listener_id",
  name: "Human Readable Name",
  description: "What this does",
  enabled: true,
  event: "email_received"
};
```

4. Export the handler, using the template's signature:

```typescript
export async function handler(email: Email, context: ListenerContext): Promise<void>
```

5. Fill the handler in three stages. Begin with a basic identity or sender check that returns early when the email does not match. Next, classify the email with `context.callAgent()`, the method for AI-powered analysis. Finish by acting through context methods; the template calls `context.notify(..., { priority: "high" })` and then `context.starEmail(email.messageId)`.